Suppose a member of a Claude Enterprise organization holds two RBAC Roles, and only one of them grants a Connector. The member may use the Connector, since a single granting role suffices, subject still to the Connector's own `enabled` switch and `tool_policies`. This role check matters only for members with the organization role `managed`; RBAC Roles place no limit on anyone else. Per-role grants can be read through List Connector RBAC Roles in the beta Connectors API.